Marit, a security analyst reviewing several internal applications, has added a dependency-checking plugin to Claude Code and wonders what to type first. One application uses an old logging library, and another is a JavaScript project with a long package list.

The plugin is Sonatype Guide, and once it is installed and the API token is set, it is used through ordinary prompts. Its marketplace listing suggests four:

- "What vulnerabilities exist in log4j 2.14.0?"
- "Scan my package.json for vulnerable dependencies"
- "What's the most secure version of lodash?"
- "Evaluate the quality and licensing of this npm package"

These match what Sonatype Guide offers. The first two look for known vulnerabilities, the third asks for a secure version recommendation, and the fourth evaluates a component on quality and licensing. Marit starts with the log4j prompt, then uses the package.json prompt for the JavaScript project.